An outside counsel serving telecom, employment and security clients wants free feeds for each without registering for keys. The Regulatory Source Catalog for the reg-feed-watcher skill, in the regulatory-legal plugin of Anthropic's claude-for-legal repository, lists four US federal primary sources that need no authentication. The FCC Daily Digest delivers orders and notices by RSS and email, and ECFS offers docket-specific feeds. DOL News Releases covers wage/hour, OSHA, OFCCP and EBSA press releases, and NIST Cybersecurity carries cybersecurity news:

```
https://www.dol.gov/rss/releases.xml
https://www.nist.gov/news-events/cybersecurity/rss.xml
```

CISA publishes alerts and ICS advisories at `https://www.cisa.gov/news-events/cybersecurity-advisories`. There the feed URL should be verified on the page, because CISA has multiple sub-feeds by content type. The catalog's URLs were verified as of May 2026.